A well-formed PNG from a Model Context Protocol (MCP) tool can still be replaced by a `text` block for reasons unrelated to the file. Check the account first: does the organization or workspace use zero data retention, Access Transparency, or customer-managed encryption keys? Then check the request: is tool result clearing on, does it include a tool or server the API recognizes as a health or finance service, and did the image arrive after a fallback model took over? Under any of these, the beta MCP connector (`mcp-client-2026-11-21`) in the Messages API can omit the image.